The instrument-data-to-allotrope skill, part of the bio-research plugin in Anthropic's knowledge-work-plugins GitHub repository, converts lab instrument files to Allotrope Simple Model (ASM) JSON or flattened CSV. It lists its key supported instruments in six categories:

- Cell counting: Vi-CELL BLU, Vi-CELL XR, NucleoCounter
- Spectrophotometry: NanoDrop One/Eight/8000, Lunatic
- Plate readers: SoftMax Pro, EnVision, Gen5, CLARIOstar
- ELISA: SoftMax Pro, BMG MARS, MSD Workbench
- qPCR: QuantStudio, Bio-Rad CFX
- Chromatography: Empower, Chromeleon

These are only the key names. The complete list, with allotropy `Vendor` enums, is in `references/supported_instruments.md`.